Narrowing a Claude Enterprise Spend Limits API listing to two specific members means naming the parameter twice. For members `user_01AbCdEfGh` and `user_01JkLmNoPq`, the query string reads `user_ids[]=user_01AbCdEfGh&user_ids[]=user_01JkLmNoPq`. A third member would add a third `user_ids[]=` entry. Repeating the parameter name with `[]` for every value is the API's format for list parameters, known as bracket notation.